**What can I do with SIP phones through the Zoom Meetings API?**

Four things: list, enable, update and delete. The SIP Phone tag in the Zoom plugin's Meetings reference (anthropics/knowledge-work-plugins) contains exactly these operations:

```
GET    /sip_phones/phones             ListSIPPhonePhones
POST   /sip_phones/phones             EnableSIPPhonePhones
PATCH  /sip_phones/phones/{phoneId}   UpdateSIPPhonePhones
DELETE /sip_phones/phones/{phoneId}   deleteSIPPhonePhones
```

The collection path lists SIP phones with GET and enables a SIP phone with POST. The path ending in `{phoneId}` acts on a single phone, with PATCH to update it and DELETE to remove it. The delete operation's ID starts with a lowercase letter, unlike the other three.